A fitness-coaching startup is linking its ECS tasks to Claude. The developer reasons that Anthropic must verify AWS's signatures somehow, and he begins hunting for signing keys to copy over by hand.

No copying is needed. In Workload Identity Federation (WIF), an AWS workload authenticates to the Claude API with an OIDC token from AWS STS, and a federation issuer registers the source of those tokens with Anthropic. The account's STS issuer URL exposes a public JWKS (JSON Web Key Set) endpoint, so the issuer uses discovery mode:

```json
{
  "name": "aws-sts",
  "issuer_url": "https://<uuid>.tokens.sts.global.api.aws",
  "jwks": { "type": "discovery" }
}
```

The `issuer_url` is the account's own URL, shown in the **Get Token Issuer URL** field under **IAM > Account settings** after outbound federation is enabled. These values apply both in the Claude Console wizard and through the Admin API.